**Q: A coworker says she has "three Claudes going at once" in Claude Code. What does that actually mean?**

She is running parallel sessions. A parallel session is another full Claude Code instance working on a separate task in its own Git worktree, which is a separate checkout of the repository on its own branch. Each session has its own conversation and its own context window, so the session building a login feature has a different history from the one fixing a rate-limit bug. The arrangement lets one engineer drive several streams of work at once. Your coworker has three tasks in flight, each in its own checkout, and she steers and reviews all three.